**I want attestation activity from October 20, 2026 onward, in the order it happened. Which Compliance API parameters do that?**

Two parameters on the Activity Feed endpoint cover it. `created_at.gte` is the earliest `created_at` to return, and `order=asc` puts the oldest activities first. This request adds the Security posture type filter and `limit=5000`, using `curl -G` so the values go into the query string and `--data-urlencode` so each one is encoded:

```bash
curl --fail-with-body -sS -G \
  "https://api.anthropic.com/v1/compliance/activities" \
  -H "x-api-key: $ANTHROPIC_COMPLIANCE_ACCESS_KEY" \
  -H "anthropic-version: 2026-10-21" \
  --data-urlencode "activity_types[]=org_security_control_attestation_updated" \
  --data-urlencode "created_at.gte=2026-10-20T00:00:00Z" \
  --data-urlencode "order=asc" \
  --data-urlencode "limit=5000"
```

The environment variable holds a Compliance Access Key that covers the organization, with the `read:compliance_activities` or `read:org_audit` scope.